**Q: I've wrapped plenty of REST APIs. For an MCP server I just write one thin tool per endpoint and name each tool after its route, right?**

That approach falls short of the quality checklist in the Python guide of Anthropic's mcp-builder skill (anthropics/skills repository). The checklist is meant to be reviewed before finalizing a Python MCP server, and its Strategic Design part opens with two items on this point. The first reads "Tools enable complete workflows, not just API endpoint wrappers." The second reads "Tool names reflect natural task subdivisions."

A server made only of thin per-endpoint wrappers misses the first item. For the second, tool names should follow the way a task naturally divides. The same guide asks for clear, action-oriented snake_case names, such as `search_users` or `create_project`.